**What does "hold fundraising flat" do under Claude's budget chart?**

*There are buttons below the budget scenarios Claude drew, one about fundraising and one about a two-year taper. What happens if I use the fundraising one?*

Those are follow-up buttons that can come with a budget scenario chart in a Claude app chat. Holding fundraising flat redraws the scenario with a constraint: that category stays fixed and the gap is redistributed to the others, which shows where the pressure really lands. It's useful because a proportional cut is rarely what you'd do in practice. You can type the same request yourself:

```
Rerun Scenario A but hold fundraising at the current dollar amount. Show me where the extra cut goes and rewrite the one-liner.
```

Scenario A here is the lost-grant case.